**Should I paste my log file into the first message so the agent can read it?** It's already uploaded through the Files API. I'm using Claude Managed Agents from C#.

Mount it instead. A previously uploaded file is added to a Managed Agents session through the `Resources` list when the session is created. Each entry is a `BetaManagedAgentsFileResourceParams` whose `FileID` is the uploaded file's ID. Below, `meta` is the object your upload returned:

```csharp
var session = await client.Beta.Sessions.Create(new()
{
    Agent = agent.ID,
    EnvironmentID = environment.ID,
    Resources = [new BetaManagedAgentsFileResourceParams { FileID = meta.ID }],
});
```

`client.Beta.Sessions.Create` is a beta method, and `agent` and `environment` are the objects you set up earlier.